Waiting for her plugin's forty test cases to finish one after another, a backend engineer considers splitting the suite across several terminal windows and merging the results herself.

Claude Code's `claude plugin eval` (v2.1.269 or later), which runs a plugin's test cases and scores them, has an option for this. `-j`, or `--concurrency <n>`, runs up to that many agent runs at the same time. It accepts values from 1 to 8 and defaults to `1`. The results still come back in case order, so nothing needs merging.

```bash
claude plugin eval . -j 4
```

The concurrent runs all share her account's rate limit. The option therefore shortens wall-clock time, but it does not raise throughput beyond what that limit allows.